A grants officer named Helen wants help checking applications, but she assumes she must first rewrite her team's standards into some special format. Those standards are scattered across a submission checklist, a written funding policy, and a weekly list of filings that need a verdict.

No rewrite is needed. Claude Tag, which runs document reviews from a Slack message addressed to `@Claude`, accepts whatever criteria a team already works from. A checklist qualifies, and so does a policy document or a filing list.

Helen names the existing document in her request, and Claude reads it from the channel's connected tool along with the material under review:

```text
@Claude review the community garden application against the funding policy, and post what's missing and anything unclear.
```

The findings come back in that Slack thread.